**The `verify` skill in the copilot-kit-ag-ui demo**

`verify` is a Claude Code skill stored at `managed-agents/copilot-kit-ag-ui/.claude/skills/verify/SKILL.md` in Anthropic's claude-quickstarts repository. Its frontmatter reads:

```yaml
name: verify
description: Build and drive the copilot-kit-ag-ui demo to verify changes end-to-end.
```

The demo is a chat app in which a Claude Managed Agent acts as a personal finance assistant and CopilotKit renders the chat. The skill instructs Claude to build and drive the real server, and it states that "`npm run typecheck` is CI's job, not evidence."